Each of Claude Fable 5.2, Claude Opus 5.6, Claude Sonnet 5.6 and Claude Haiku 5.5 comes with breaking changes on Claude Platform. Three of them, Claude Opus 5.6, Claude Sonnet 5.6 and Claude Haiku 5.5, also have documented behavior differences. Every one of the four has a "What's new" page covering its changes. The page for Claude Fable 5.2 addresses breaking changes, feature support and pricing, while the Opus 5.6 and Sonnet 5.6 pages add feature support and the Haiku 5.5 page adds new features to their breaking changes and behavior differences.